A User OAuth app calling the Zoom REST API should put the keyword `me` in the user path rather than a `userId`. A request like this one is marked wrong for such an app:

```javascript
// WRONG (User OAuth app)
fetch('https://api.zoom.us/v2/users/user@example.com', {
  headers: { 'Authorization': `Bearer ${userToken}` }
});
```

The corrected URL is `https://api.zoom.us/v2/users/me`. Checking `me` usage and switching to `me` for User OAuth is the fix that the partner-built Zoom plugin's common-fixes table, in anthropics/knowledge-work-plugins, gives for a "404 User not found" error.